A consultant setting up claims screening for a client has completed a full sweep and wants to know when to start looking for uncovered patterns, and how that search gets launched.

PROPOSE-DETECTORS.md, part of the fraud-detection skill in Anthropic's anthropics/healthcare repository, gives Claude the timing and the call. The proposal step runs after step 5 of the skill's SKILL.md, at the point where `$FRAUD_OUT_DIR/referrals.final.json` exists. Claude is told to call the Workflow tool with this script path and these arguments:

```
scriptPath: ${CLAUDE_PLUGIN_ROOT}/skills/fraud-detection/workflows/propose-detectors.js
args: { corpusDb, quarter, lob, pluginRoot, dataRoot, outDir: $FRAUD_OUT_DIR }
```

The `outDir` argument is set to `$FRAUD_OUT_DIR`, the same directory that holds the final referrals file. For the consultant, the presence of `referrals.final.json` is the sign that the sweep has reached the point where proposals can be generated.